**No need to reverse-engineer the setup commands**

Working backward from shell history, a developer at a wedding-planning app is trying to guess how to undo the setup that gave Anthropic verification access to the company's AWS account. That access was granted while linking the account in the Verification Portal at portal.anthropic.com.

The portal already has the instructions. Open the linked account's page and look under **How to revoke**, which explains how to remove the access. You can do this at any time.

Two consequences are worth knowing first. The account stays linked, since unlinking goes through your Anthropic account team or Anthropic support. And for an AWS account or a Google Cloud project, refreshing the linked account won't be possible until you grant the access again.